A travel agent's assistant has three airline sites open at once. The developer behind it needs to inspect a fare page that is not the one currently in front, and he wants to know how a call picks its tab.

In the Claude Platform's beta Messages API, three browser toolset tools handle this the same way: `read_network`, which lists recorded network requests, `read_page`, which returns the accessibility tree, and `screenshot`, which captures the viewport. Each accepts an optional `tab_id`, a string or null, that names the tab to act on. When `tab_id` is omitted, the tool defaults to the active tab. To reach the background fare page, the input must carry that tab's identifier, which the `list_tabs` tool reports along with each tab's title and URL.

```json
{ "tab_id": "<tab_id from list_tabs>" }
```